An engineering manager tracks her team's Model Context Protocol (MCP) proposal on a planning board. The card says "accepted, finish it", and she needs concrete tasks that engineers can close.

SEP-2484, a Process SEP (numbered MCP proposal) created on 2026-03-27, supplies them. A Standards Track SEP that introduces or modifies observable protocol behavior moves from `Accepted` to `Final` only when all three conditions hold:

1. A conformance scenario tagged with the SEP number is merged into the conformance repository, targeting the repository's draft spec-version tag for the upcoming release.
2. A traceability file, mapping each requirement to a check or a documented exclusion, accompanies the scenario.
3. The scenario passes against the SEP's reference implementation.

She can make one card per condition. A merged scenario that fails against the reference implementation, or that lacks its file, leaves the SEP at `Accepted`.